A cloud records company is releasing an edition of its product for federal agencies, state offices and police departments. Its contracts lawyer, Helen, wants to know whether a launch review built around commercial software will notice the change of customer.

The launch-review skill in the product-legal plugin of Anthropic's claude-for-legal repository adds a government / public sector overlay because its base 8-category framework is enterprise-SaaS-shaped. The overlay tells Claude to surface these regimes before calibrating severity:

- FedRAMP (Low / Moderate / High)
- FAR / DFARS
- CMMC where applicable
- state-level equivalents such as StateRAMP
- CJIS for law-enforcement data
- IRS Publication 1075 for tax data
- state procurement rules

Several entries depend on the facts of the launch: CMMC where it applies, CJIS for law-enforcement data and IRS Publication 1075 for tax data. Claude is to ask the overlay question alongside the base question in each affected category.